After students answer the one-item exit ticket that closes a science lesson, their responses get sorted three ways. A response lands under "Got it", under "Almost there", or under "Needs re-teaching". This three-bucket sort comes from the science guidance of `k12-lesson-plan-creation`, the lesson-building agent skill that Anthropic publishes in the anthropics/k12-teacher-skills repository on GitHub and includes with Claude for Teachers.